`format: anthropic-messages` changes what `inference.gateway.url` holds on a self-hosted Claude Managed Agents server that uses the `gateway` provider. For this format, which is for a model gateway that takes Claude API requests, `url` is the whole URL of the gateway's Messages route. It contains no `{model}` placeholder.

```yaml
inference:
  gateway:
    url: "https://llm-gateway.example.com/v1/messages"
    format: anthropic-messages
```